Kwame, who builds tools for a newsroom, added his saved fact-checking agent as a helper that his editor agent can spawn. He then assumed that the programs the editor agent writes for longer jobs could use the fact-checker too.

Claude Managed Agents keeps two lists for these cases in its beta Agents API. `subagents.predefined_agents` names the saved agents that an agent can spawn as session threads. `workflows.predefined_agents` names the saved agents that a workflow run's plan can use, the plan being the program that the agent writes. The lists are separate, and an agent placed in one is not added to the other.

Kwame had filled in only the subagents list. To make the fact-checker available both as a session thread and inside a plan, he names it in both lists. Each list takes at most 20 entries.